**Our gateway redirects the root URL to the real handler, and sometimes it returns 503. Surely Claude Tag's connection check follows the redirect?**

It doesn't. The gateway connection check in Claude Tag's Federated agent access doesn't follow redirects, so the empty `POST` has to be answered directly at the address itself, with nothing after the host.

The check expects 401 or 403 for a token whose subject isn't your organization, and 2xx for the token for your **Control subject**. Any other status fails it, and that includes a 503. A 503 from the gateway usually means it can't reach `https://identity.anthropic.com` to fetch the signing keys, so confirm that the gateway can get to that host.